The tablet-sized server at a rural feed store loses its connection most afternoons and reboots during storms. Each time, the reordering assistant is left with unfinished work, because its Python client is the simple streaming loop for custom tools in Claude Managed Agents (beta). That loop does not handle dropped streams or restarts.

The reference custom tool loop fits this shop. It keeps the state of each tool call from the session's own events, so after a reconnect or a fresh start it can work out where every call stands.

Recovery has a cost that the developer must plan for: a tool that was running when the process died runs again. His `place_supplier_order` function therefore has to be safe to repeat. He makes it look for an existing order with the same reference number and return that order instead of placing a second one.